Confirmation from your Anthropic account team is the gate at the end of zero data retention (ZDR) setup for end customers on Amazon Bedrock. Ask the team to confirm that ZDR is on. Once they have, move the traffic of eligible end customers into the AWS account, and include each customer's user profile ID in the request body. Hold off on telling any end customer that ZDR applies before that. Customers who aren't eligible stay in a different AWS account, one that isn't opted in.